Code deployed to Cloudflare Workers or Vercel Edge Runtime can call the Claude API through AWS Bedrock with a supported Anthropic library. So can code on Bun 1.0 or later, Deno v1.28.0 or higher, Nitro v2.6 or greater, and Node.js 18 LTS or later, as long as the Node.js version has not reached end of life. Tests run under Jest 28 or greater in the `"node"` environment, though not in `"jsdom"` at this time. These are the supported runtimes of the Anthropic SDK for AWS Bedrock, the TypeScript and JavaScript package `@anthropic-ai/bedrock-sdk`.